Teaching reading comprehension dynamically and naturally, as an expert human tutor would, became an opportunity when large language models (LLMs) emerged, according to Chief AI Scientist Ran Liu. Comprehension here covers understanding meaning, making inferences and connecting ideas. Liu's company had a product that was already strong, over years, at foundational word recognition, but it could still improve on comprehension and on knowledge building through reading. Anthropic's case study tells this history about Amira, the AI reading technology from Amira Learning.